**Our Inference hooks server handles prompts already. When it gets a request about tool calls, do I need a different response format, and can a deny pull back what Claude already wrote?**

Reuse the format you have. In Inference hooks for Claude Enterprise, that request is a tool call frame, and it takes the same verdict body under the same rules: HTTP 200 with JSON whose `action` is `allow` or `deny`.

On `allow`, the tool calls run and the response carries on. On `deny`, all of the tool calls are stopped, and the response ends with the error that a denied prompt produces, your `deny_reason` included.

```json
{
  "action": "deny",
  "deny_reason": "These tool calls are not allowed by your organization's policy."
}
```

A deny can't retract anything, though. Text delivered ahead of the first tool call stays delivered.